The Models overview is the page of the Claude Platform documentation that offers performance comparisons between Claude models. Anthropic recommends reviewing it as a source of help when migrating from previous Claude versions to the latest models. Its role is distinct from that of the API overview, which gives detailed specifications, and from the Claude Platform release notes, which report API updates.